A freelance developer is writing a handover note for a client whose team uses Loops. The client has asked her a precise question: if they connect Loops to Claude, which named actions will Claude gain? She wants to copy the names exactly.

The answer is on the Loops plugin's page in the Claude marketplace, at claude.com/marketplace/plugins/loops. Under the heading "Tools," meaning the named operations that the plugin provides, it lists four:

- `describe`
- `execute`
- `search`
- `teams`

The listing gives these names without explaining each one, so her note records them as written. She can add the listing's broader claim that the plugin lets users manage contacts and mailing lists, send transactional emails, work with events, and access everything else available through the Loops API by telling Claude what they want to do.